Claude Opus 5.5 is a model for long-running agentic coding and knowledge work, launched on September 22, 2026. Its model ID is `claude-opus-5-5`. It has a 1M token context window, 128k max output tokens, and adaptive thinking that is always on. Pricing is $4 / $20 USD per MTok (million tokens), while Claude Opus 5 is priced at $5 / $25 USD.